`claude-opus-5-6` returns a `thinking` block in Anthropic's Claude Messages API tool loop example even though the request bodies hold nothing beyond `model`, `max_tokens`, `tools` and `messages`. The block's text is empty, and it comes before the `tool_use` block, which is Claude's tool call, in the first response:

```json
{
  "content": [
    { "type": "thinking", "thinking": "", "signature": "EosnCkYICxIMMb3L" },
    {
      "type": "tool_use",
      "id": "toolu_01T1x1fJ34qAmk2tNTrN7Up6",
      "name": "get_weather",
      "input": { "city": "San Francisco" }
    }
  ]
}
```